Kwame manages a two-person engineering team at a tutoring company. His developer complains that she retypes the same app settings whenever she restarts her local tunnel, and Kwame asks whether a small expense would end the chore.

The cause is the free tier of ngrok, the HTTPS tunnel used for local development of a Zoom App. Free ngrok URLs change on every restart, and each change means editing four places in Zoom Marketplace: the Home URL, the Redirect URL, the OAuth Allow List and the Domain Allow List.

The Zoom Apps SDK Debugging Guide in the Zoom plugin for Claude offers a tip: get ngrok's paid plan, which the guide lists at $8 per month, for a stable subdomain. Its example is `https://myapp.ngrok.io`. With an address that stays the same, those four entries do not need a new URL after a restart.